Eric Pace leads the AI Center of Excellence at Cox Communications, and for five years he heard the same request from company leadership. He put it this way: "We want actual marketing automation," adding, "not automated steps in the flow, not more SaaS applications that make it easier for humans to do what they're already doing." The Claude customer case study on Cox, dated June 29, 2026, states that the building blocks for such automation did not exist until recently.